Use of the auth header by the Mantle client in Anthropic's TypeScript Bedrock SDK dates from 2026-04-23, about two weeks after the client itself was created on 2026-04-07. In version terms, `@anthropic-ai/bedrock-sdk` 0.28.0 introduced the Bedrock Mantle client and 0.29.0 brought the auth header change, so releases before 0.28.0 have no Mantle client.